**The secret switchover in Inference hooks**

The switchover is the short period after an Inference hooks signing secret is rotated. Rotation itself cuts over immediately, but the AI security server (the HTTPS service that verifies requests and returns verdicts for a Claude Enterprise organization, the only kind with this feature) can keep receiving requests signed with the previous secret for about a minute, plus whatever was already in flight. During the switchover the server should treat a signature from either secret as valid, so that these late requests aren't rejected.